**`additionalRedirectReferrerHosts` in `inferenceGatewayOidc`**

`additionalRedirectReferrerHosts` is a string of space-separated hostnames in the Claude Desktop on 3P `inferenceGatewayOidc` object (deprecated, still working). The listed hosts are accepted as the referrer of the sign-in callback, in addition to the authorization URL's host. If the app rejects a callback because of its referrer, the app log names the rejected host, and that hostname is the one to add.

```json
"additionalRedirectReferrerHosts": "<host-one> <host-two>"
```